An operations director at a logistics company has three AI experiments that impressed the board and then stalled before anyone used them in daily work. She is looking for an outside partner and wants one that relies on the technology itself before recommending it to clients.

Blank Metal fits that description. It is an AI-native engineering firm, founded in 2025, and its business is helping enterprises take AI from pilot to production. Anthropic's customer Q&A with the firm lists it as a small professional services company located in North America, with a team of 30 people.

On her second concern, the Q&A says that Blank Metal runs its own operations on Claude before deploying anything for a client. Chief Revenue Officer Elli Rader described the team using Claude Cowork and Claude Code for business development, scheduling and the day-to-day work of getting a company off the ground.